A teaching assistant wants an AI to debug each of forty student submissions. Her script rebuilds everything for every student: the same instructions, the same model choice, the same sandbox settings.

The Claude Managed Agents API separates the parts that repeat from the part that changes, using three resources. An agent is a reusable config that holds the model, system prompt and tools. An environment is a container template that covers packages and networking. A session binds one agent to one environment, mounts any files the agent needs, and produces an event stream.

She creates the agent and the environment once, with `client.beta.agents.create` and `client.beta.environments.create` in the Anthropic Python SDK. For each submission she calls `client.beta.sessions.create` with that student's files. Each session is one self-contained run, so forty submissions take one agent, one environment and forty sessions.